For requests to Claude in Amazon Bedrock on the `bedrock-mantle` endpoint, choose between cURL (which signs with `--aws-sigv4`) and the client SDK. One Claude Platform tool is missing from that list because it produces no request signature for `bedrock-mantle`, although calling the other Amazon Bedrock endpoint, `bedrock-runtime`, from it is possible. That tool is the `ant` CLI.